It took weeks to ask other vendors for prices after a supplier's bad resin reached a customer, and a purchasing director wants to know which step owns the delay.

In the Claude for Manufacturing plugin, that window is the escape-to-RFQ metric of Chain 5, the sequence of skills named supplier escape to alternate source. An escape means that suspect parts got to or past a customer, and an RFQ is a request for quote. The window runs from escape detected, to supplier-caused determination, to RFQ issued, and no single skill controls it.

The metric is therefore segmented. The `ncr-writeup` skill opens it and owns detection and containment speed in the first segment, alongside the investigation time of `root-cause-capa`. The second segment belongs to `supplier-quote-request`.